Suppose a person asks Claude to work out the square root of 3 using JavaScript, and a way to run JavaScript is available to the model. Claude chooses on its own to run the code and so gives an accurate result. A developer who wants to extend Claude's abilities in this manner through the Model Context Protocol (MCP) should reach for the tool primitive, which here takes the form of a JavaScript execution tool.